**Seeing why a resumed SSH session stopped at its first message**

A user connects Claude Desktop to a remote host over SSH, selects a saved session through `/resume`, sends the first message, and the session doesn't continue. When the card's title is only `Something went wrong`, the next step is to have the user try again to see the reason. Failures at this point can also show up under the title `Couldn't start Claude Code on <host>`.